Suppose an order has been submitted and the connection then drops. What the client can still establish about the order's outcome is a sample question posed by the Financial Services Interest Group (FSIG) of the Model Context Protocol (MCP) community. The group offers it as an illustration for discussion, and files it under the topic named auditability and operational control.